**A nightly job stops with `auth_required`**

Priya maintains a build pipeline for a logistics company. On her laptop, listing the tools of an OAuth-protected MCP (Model Context Protocol) server opens a browser for sign-in. The same command in the nightly job stops at once with `auth_required`.

This is how the MCP Inspector CLI (`mcp-inspector --cli`) is meant to behave. By default it runs the same loopback OAuth flow as the Inspector's terminal interface (TUI): it launches a browser and waits for a callback on localhost, which a CI job can't complete. When neither `--stored-auth-only` nor `--use-stored-auth` is passed and there is no TTY (interactive terminal) on stdin or stderr, the CLI fails fast with `auth_required` and exit code `3`. It does not hang for fifteen minutes on a callback that nobody will complete. For predictable CI runs, Priya adds `--stored-auth-only`.